`web_search_count`, the top-level field in the List User Activity endpoint of the Claude Enterprise Analytics API, once missed some searches. It did not count every search tool that Claude uses in chats. A fix announced as live on November 23, 2026 added the missing searches, so the value can be higher, and most of the added searches come from Chat and Cowork unified. The correction covers data for November 17, 2026 (UTC) and later, with no recount of earlier days.